**`list_cost` and `server_tool_use` in a Managed Agents usage snapshot**

`list_cost` and `server_tool_use` are two optional fields of `BetaManagedAgentsSessionUsageSnapshot`, the point-in-time record of a session's cumulative usage in the beta Claude Managed Agents API. `list_cost` is a `BetaMonetaryAmount` holding the session's cumulative list cost across all turns, priced at public list rates. `server_tool_use` holds the cumulative usage of server-executed tools, also across all turns.

```
list_cost: optional BetaMonetaryAmount
server_tool_use: optional BetaManagedAgentsServerToolUsage
```